**Zero-cost screening of recorded conversations**

History edits that invalidate thinking blocks on Claude Opus 5.5 and other preserved-thinking models can be spotted before any money is spent. The trick is to resend the recorded requests to an endpoint that performs the conversation check without sampling a response, and to treat each 400 as a marker of a break. That endpoint is `/v1/messages/count_tokens` on the Claude API, and the Python probe reaches it like this:

```text
python3 shared/preserved-thinking-migration/drop_block_probe.py captures/ --yes --count-tokens --mode error
```

The billed `/v1/messages` replay comes after this screening.